# True or false: six claims about the Spend Limits API

The Spend Limits API manages per-member spend limits for Claude Enterprise organizations (not Claude Console organizations). Judge each claim.

**"An `amount` of `"0"` on an effective spend limit row means no cap was set."** False. `"0"` restricts the member to included usage only, and a near-cap scan should treat it as already at the limit. Unlimited is `null`. Only a positive `amount` serves as a divisor for `period_to_date_spend`.

**"A query parameter returns members past 80 percent of their cap."** False. No server-side filter exists for that ratio. Fetch the rows from `GET /v1/organizations/spend_limits/effective` and compare them in your own code.

**"A workflow that also reads cost data needs a second key."** False. The cost endpoint of the Usage and Cost Analytics API does require `read:analytics` in addition to the spend limit scopes, but one Admin API key can hold the scopes for every API involved. The primary owner selects them when creating the key.

**"In an automated review of increase requests, the organization writes the approval rules."** True. The job lists pending requests, applies its own policy, and then resolves them. One possible policy auto-approves members whose current `amount` is below a threshold and leaves larger caps for manual review.

**"Approving a request needs only its ID."** False. The new cap is supplied too, as in this Python SDK call:

```python
client.beta.organization.spend_limits.increase_requests.approve(
    "slir_01AbCdEfGhIjKlMnOpQrSt", amount="75000", suppress_notification=True
)
```

Denying uses the deny endpoint with that same ID.

**"`suppress_notification: true` suits a team with its own notifier."** True. Pass it when your system tells the requester the outcome.